**`summarize_ring`**

`summarize_ring` is a Python function in the Claude Cookbook's MongoDB Atlas recipe for Claude Managed Agents that turns a `$graphLookup` chain of transactions into fraud-ring signals. `circular_flow` becomes true when a recipient in the chain is the seed account. `layering` needs 5 or more transfers under 1000, counted as `small_transfers`. The function also reports `network_size` and `unique_accounts`, and it ends as follows:

```python
network_size = len(chain)
layering = small_transfers >= 5
return {
    "network_size": network_size,
    "unique_accounts": len(accounts),
    "circular_flow": circular_flow,
    "layering": layering,
    "suspicious_patterns": circular_flow or layering or network_size >= 3,
}
```